**Where a telemetry destination's traces are sent**

A telemetry destination without a separate traces URL receives traces at its whole endpoint URL with `/v1/traces` appended. A destination can instead have a separate URL for traces, and Anthropic's Compliance API logs that address reduced to scheme, host and port (older events may show it in full). In a `platform_telemetry_destination_created` activity from `GET /v1/compliance/activities`, the address is `endpoint_url` inside the `traces` object, and the field is left out when no separate URL exists.